**Specification: a `startSession` helper with three modes (Claude Managed Agents, TypeScript SDK)**

This helper wraps `client.beta.sessions.create()`. Its caller supplies an agent already made with `client.beta.agents.create()`, an environment ID and a mode. Agents are versioned, and each mode maps to one form of the `agent` field, which determines the configuration that runs.

**Mode `latest`.** The helper sends the bare ID string, such as `"agent_abc123"`. The session uses the agent's latest version.

**Mode `pinned`.** The helper sends `{type: "agent", id, version}`, which selects one exact version. For an agent that was just created, both values come from the create response:

```ts
const session = await client.beta.sessions.create({
  agent: { type: "agent", id: agent.id, version: agent.version },
  environment_id: environmentId,
  async_tools: { type: "enabled" },
  title: "Hello World Session",
});
```

**Mode `override`.** The helper sends `{type: "agent_with_overrides", id, version?, ...}`. Requirements for this mode:

- It accepts replacements for five settings: `model`, `system`, `tools`, `mcp_servers` and `skills`.
- It treats `version` as optional and includes the key only when the caller gives one.
- It tells callers that the overrides apply to the session being created and to no other session.

```ts
const session = await client.beta.sessions.create({
  agent: {
    type: "agent_with_overrides",
    id: agent.id,
    system: "You are a terse code reviewer.",
  },
  environment_id: environmentId,
});
```

**Note on `async_tools`.** The pinned example enables it, which lets the agent continue working and read messages while tool calls run. The option is create-only, is off when omitted, and changes how the client answers calls.